**Q: I recall having to flip a setting before Claude would search the web back when the feature came out. Am I remembering that correctly, and which model was it?**

Your memory is right. At the launch on March 20, 2025, Anthropic's getting-started instructions had two steps: toggle on web search in your profile settings, then start a conversation with Claude 3.7 Sonnet. After that, Claude 3.7 Sonnet would search the web to inform its response when applicable. Those instructions applied to the initial feature preview, which was open to all paid Claude users in the United States.